An engineer is building a coding agent with Claude for a large repository. When a user asks "where do we retry failed payments?", the agent runs text searches for "retry" and "payment" and misses the function, which is named something else entirely.

Finding code by meaning calls for embeddings, numerical representations of text that measure semantic similarity. Anthropic has no embedding model of its own, and Voyage AI by MongoDB, the provider its guide covers, offers one for this job. `voyage-code-4` is the latest-generation model optimized for code retrieval and agentic coding applications. It has a 32,000-token context length and returns 1024 dimensions by default. `voyage-code-3` is its previous generation, so the engineer should choose `voyage-code-4` to use the current one.

She embeds source snippets with the `voyageai` Python package:

```python
import voyageai

vo = voyageai.Client()
snippets = ["def resubmit_charge(order): ...", "def render_receipt(order): ..."]
result = vo.embed(snippets, model="voyage-code-4", input_type="document")
```